Samira is writing a parser for the browser actions that come back from the Claude Messages API. She would like one routine for all of them instead of a separate one per action.

That works, because blocks such as `BrowserReadNetworkToolUseBlock`, `BrowserReadPageToolUseBlock`, `BrowserRightClickToolUseBlock` and `BrowserScreenshotToolUseBlock` share one shape:

- `type` is `"tool_use"`.
- `id` is a string matching the pattern `^[a-zA-Z0-9_-]+$`.
- `caller` says which party invoked the call.
- `input` is specific to the tool.
- `name` is `"read_network"`, `"read_page"`, `"right_click"` or `"screenshot"` for these four blocks.
- `toolset_name` is `"browser"`.

Samira's routine can confirm that `toolset_name` equals `"browser"`, then branch on `name` to interpret `input`. When `name` is `"read_page"`, for instance, `input` is a `BrowserReadPageInput`, and when it is `"screenshot"`, `input` is a `BrowserScreenshotInput`.